**My Claude Managed Agents client hit a plain non-API exception. Why would the TypeScript reference loop survive it mid-stream but crash on it during connect?**

The two phases have different rules. While reading an open stream, every error leads to a reconnect, because some runtimes raise their own error when a stream times out. While opening the stream, retrieving the session or listing history, the loop rethrows unless the error is an `Anthropic.APIError` with status 408, 409, 429, 5xx or no status:

```typescript
} catch (error) {
  if (!(error instanceof Anthropic.APIError)) throw error;
  const status = error.status ?? 500;
  if (status < 500 && ![408, 409, 429].includes(status)) throw error;
} finally {
  stream?.controller.abort();
}
await sleep(1000);
```

Every attempt finishes by aborting its stream, and the next attempt begins after a one-second pause.